A member of an organization might set a Google Drive tool to **Always allow**, or work in **Auto** permission mode, and still see Claude request approval before a change. On Team and Enterprise plans, that can happen. Members on those plans may also find their approval options for the Google Drive connector restricted, because limiting them is within the power of the organization's Owner or Primary Owner.